**Jurisdiction assumption in use-case-triage**

`use-case-triage`, a skill in the `privacy-legal` plugin of Anthropic's anthropics/claude-for-legal repository, assumes the jurisdictional scope specified in the user's configuration. It warns that its classification may not apply as written if the processing activity, the controller or the affected data subjects fall under a different jurisdiction. The reason it gives is that privacy rules, assessment triggers and lawful bases vary materially by jurisdiction: GDPR vs. state consumer privacy laws vs. sectoral.